`thinking={"type": "between_tools"}` is the Python setting that makes Claude Sonnet 5.5 run with thinking off on the Messages API; that model uses it in place of `"disabled"`. It matters to developers coming from Claude Sonnet 5, 4.6, 4.5 or 4, or Claude Haiku 5.5 or 4.5, who fall back to Claude Sonnet 5.5. The fallback is meant only for when Claude Sonnet 5.6 stays too slow at `low` effort and with a prompt to think less.

```python
client.messages.create(
    model="claude-sonnet-5-5",
    max_tokens=4096,
    thinking={"type": "between_tools"},
    output_config={"effort": "high"},
    messages=[{"role": "user", "content": "..."}],
)
```